A product manager at a travel company has thousands of destination photos with no captions. Her team has been typing descriptions by hand, and she wonders whether a language model could look at each photo and write the text itself.

The Claude API fits this job, because Claude models support image inputs. One request can carry both a picture and a written instruction, placed together in the same user message as an image block and a text block. The instruction can ask for something factual or something creative. In the Claude Cookbook tutorial published March 3, 2024, whose code calls `claude-opus-5-5`, a photo of Machu Picchu sent with "Describe this image in two sentences." came back with a short description of the ruins and mountains. A sunset photo sent with "Write a sonnet based on this image." produced a poem titled "Lighthouse at Dusk."